**Can my spawn-runner hook tell why it was called?**

*I run on-demand runners for Claude Code cloud sessions on our own infrastructure. The hook fires and I have no idea what triggered it.*

Yes. In a Claude Code self-hosted environment (public beta on Team and Enterprise plans), the orchestrator passes the reason for each spawn request to your `spawn-runner` hook, the executable that starts a runner on demand. The reason arrives in the environment variable `CLAUDE_RUNNER_SPAWN_REASON`. Log it together with `CLAUDE_RUNNER_SESSION_UUID` so that each line ties a cause to a session:

```bash
printf 'session=%s reason=%s\n' "$CLAUDE_RUNNER_SESSION_UUID" "${CLAUDE_RUNNER_SPAWN_REASON:-}" >&2
```

This requires Claude Code v2.1.318 or later on the orchestrator. The variable can be unset, which is why the example reads it with the `:-` default.